**Updating many prompts without editing each by hand**

A language-tutoring startup has dozens of prompts scattered through its codebase. The developer responsible for moving them to Claude Opus 5.6 has been opening files one at a time and comparing each with a checklist of model behaviors.

Claude Code can do the updating. Its `/claude-api` command takes a request that names the target model and points to the prompting guide:

```text
/claude-api update my prompts for claude-opus-5-6 using https://platform.claude.com/docs/en/build-with-claude/prompt-engineering/prompting-claude-opus-5-6. Only fix behavior that I confirm.
```

The last sentence asks Claude Code to limit its changes to behaviors that the developer confirms. This matches the recommended approach for Claude Opus 5.6: prompts that run on Claude Opus 5.5 stay as they are, except where a documented behavior actually shows up.